**Two engineers budget a manual-search bot that uses Claude API citations**

*Priya and Tomas are planning a bot that answers questions about a long equipment manual, using `claude-opus-5-6` on the Messages API. Citations will link each claim to the passage that supports it.*

**Tomas:** My worry is that turning citations on inflates every request.

**Priya:** Input tokens go up slightly. The increase comes from system prompt additions and from chunking, which divides the document into citable units.

**Tomas:** And the quotes in the reply? Some of these passages are long.

**Priya:** The quote arrives in a field called `cited_text`, and that field isn't counted as output. Internally a citation is produced in a standardized format, which then gets parsed into the quoted text and the location indices. `cited_text` is there for our convenience.

**Tomas:** We resend earlier answers in follow-up turns, though.

**Priya:** It isn't counted as input tokens when it's passed back, either.

**Tomas:** So the manual is the big item. Can we cache it?

**Priya:** Yes. Citations work with prompt caching, and also with token counting and batch processing. We add `cache_control` to the top-level document block:

```python
manual_block = {
    "type": "document",
    "source": {"type": "text", "media_type": "text/plain", "data": manual_text},
    "citations": {"enabled": True},
    "cache_control": {"type": "ephemeral"},
}
```

**Tomas:** Does that cache the citations too?

**Priya:** No. Citation blocks generated in a response can't be cached directly. The documents that they reference can, provided they reach the minimum cacheable length. Later requests with the same manual benefit from the cached content and can still come back with citations.

**Tomas:** How much is a cache read?

**Priya:** The price differs by model, so we use the figure for ours.